**`clear_tool_uses_20250919` and async calls**

`clear_tool_uses_20250919` is the context editing option on the Claude Messages API that clears tool results. It leaves every async call (one answered with a `tool_result` whose `status` is `"running"`) and all of that call's results in place, even after the call has ended. Those results can keep the prompt over an `input_tokens` trigger, which is the default trigger. Each new ordinary result can then cause an older one to be cleared, invalidating the prompt cache each time. Set `clear_at_least` to clear in larger batches.